A board game publisher wants Claude to turn designers' notes into consistent rulebooks. The developer plans to add reusable guidance but has no record of how Claude performs today, so any later improvement would be impossible to show.

Evaluation-driven development of an Agent Skill on Claude Platform solves this by running Claude without the Skill for two purposes. The first is finding gaps: she gives Claude representative rulebook tasks and documents specific failures or missing context. From those notes she builds three scenarios that test the gaps. The second purpose is a baseline, a measurement of Claude's performance with no Skill present.

Only then does she write the Skill's `SKILL.md` instructions, keeping them to what the gaps require. Each later evaluation run is compared against the baseline, and the comparison guides the next refinement.